A pull request can merge while one of its classifiers is still running again. If the Claude Approvals check was already passing, it can stay that way, because the classifier's previous answer can count until a new one replaces it. This matters to anyone who asks for another look from Code Review or a custom classifier such as `repo/change_risk` by commenting `@claude approvals rerun <classifier>`.